Anthropic's article "Building AI agents for startups" says a startup's first agent deployments do more than deliver immediate wins. They teach the company what matters for its specific context: how its data integrates with agents, what prompting works for its use cases, and how its workflows need to adapt. The article calls these insights the playbook for scaling.